A data analyst at a stamping plant is puzzled. Every export loaded without complaint, every column was filled in, and the conclusions still turned out wrong. How can clean data mislead like that? The `time-config.md` reference file in the Claude for Manufacturing plugin describes this failure: a misaligned timestamp is "a hole that looks like a value." No error is raised, because the record exists and is well-formed. It is simply wrong by an hour. Each downstream correlation that uses the record inherits that error and still looks perfectly reasonable. For this reason the file ranks cross-system timestamp alignment among the plugin's highest-risk correctness issues, and its onboarding time interview establishes each data source's clock and then tests the declaration against the data.